Omar administers Claude for a company with dozens of Slack channels. A QA team complains that its channel's sessions start somewhere unexpected, and Omar never chose anything for that channel specifically.

Claude Tag picks where a channel session runs from the settings around it. Sessions use the environment or runner pool set on the nearest scope, meaning the closest level with a setting, such as the channel or its workspace, or the one set by a matching channel rule. When none is set, they run on the organization's default environment. Omar opens the channel's page, where the line under **Environment** names a channel rule if one sets it; Slack Connect channels and channels with channel-only access don't use that rule's environment. To direct the QA sessions elsewhere, he pins an environment on the scope through the picker, which lists only environments scoped to the organization.